Switching Claude Code out of auto mode doesn't always take the classifier model out of the picture. In Manual, `acceptEdits`, and `dontAsk` permission modes, one kind of action can still reach the classifier, and a matching allow rule doesn't prevent it. The actions in question are the browser actions that Claude performs through Claude in Chrome.